**Lookup table for the placeholder update's text**

The placeholder progress update is the `thinking` block that can end a Claude API response stopped early after a tool call or result, on supported models such as Claude Opus 5.6 and without Resumable Messages. Its text depends on thinking `display`:

| `display` | Text |
|---|---|
| `"omitted"` | empty |
| `"updates"` (beta `thinking-display-updates-2026-08-18`) | `This part of the response was interrupted before it finished.` |
| `"summarized"` | exactly that sentence |
| `"titles"` | that sentence plus a newline |